**Q: "Test this connection" came back green for our client-certificate MCP server. We're done, yes?**

Not yet. In the in-app configuration window of Claude Desktop on 3P, **Test this connection** can pass either way: when the server insists on a TLS client certificate, and when it lets connections through without one. A pass therefore doesn't settle the question for a remote server in `managedMcpServers`.

Add a second check by going to **Plugins > Your plugins > Show all** in Claude Desktop and confirming that the server connects there. Also have the server reject the TLS handshake or answer HTTP 403 when no certificate is presented.